When a semester ends at a law school clinic, the students who are leaving need to pass their cases cleanly to the students who are arriving. Per-case transition memos and a single cohort summary serve that purpose. Anthropic's legal-clinic plugin (Claude for Law School Clinics), found in the GitHub repository anthropics/claude-for-legal, generates both through a skill named `/semester-handoff`.